Priya is a data engineer who spends mornings on the platform team's pipelines and afternoons on the data team's models. Her company runs Claude Code through Claude apps gateway on AWS, a private endpoint that signs developers in through the corporate identity provider (IdP) and forwards requests to Amazon Bedrock. Finance wants each of her sessions charged to the team the work was for.

The deployment already splits spend with Bedrock application inference profiles, one per team and model, each tagged with its team and given its own model id in `gateway.yaml`. To let Priya pick, the administrator gives the pair of teams its own IdP group, such as `team-platform-and-data`, and its own policy under `managed.policies`. That policy sits above the single-team policies and allows both teams' ids. Priya then starts each session on the id of the team she is working for, for example `claude --model data-claude-opus-4-8`.